`@anthropic-ai/bedrock-sdk` and the four other TypeScript platform packages (`@anthropic-ai/vertex-sdk`, `@anthropic-ai/foundry-sdk`, `@anthropic-ai/aws-sdk`, and `@anthropic-ai/google-cloud-sdk`) go from the MIT License to the Apache License, Version 2.0 in their own 1.0.0 releases. This is part of the relicensing of the Claude API SDKs that starts with the versions for API version `2026-10-21`. In Java the scope is stated by group instead: the change covers every `com.anthropic` artifact. Earlier versions remain MIT, and no code changes are needed.